**`CLAUDE_CODE_USE_POWERSHELL_TOOL` on Windows with Git Bash**

`CLAUDE_CODE_USE_POWERSHELL_TOOL` plays two roles for Claude Code on a Windows machine that has Git Bash. For claude.ai and Console accounts, the PowerShell tool is already on by default, so the variable serves to turn it off with the value `0`. In Amazon Bedrock, Google Cloud's Agent Platform, and Microsoft Foundry sessions, the variable has to be `1` to enable the tool. This PowerShell example disables the tool for a claude.ai or Console account:

```powershell
$env:CLAUDE_CODE_USE_POWERSHELL_TOOL = "0"
claude
```